**`data_controls.update` with `storage` alone**

`data_controls.update`, a beta method in the Python SDK, accepts a call with no `cmek` argument. That form is for a platform that offers Enterprise Frontier Safeguards (EFS, beta) on Google Cloud without its own encryption key. It passes the number of the project that calls Claude and the `storage` settings, using an admin token because a Console Admin API key can't save buckets.

```python
import anthropic

client = anthropic.Anthropic()

controls = client.beta.organization.providers.google.projects.data_controls.update(
    "123456789012",
    storage={
        "type": "enabled",
        "buckets": {
            "eu": {
                "project_number": "BUCKET_PROJECT_NUMBER",
                "bucket_name": "YOUR_BUCKET_EU",
            },
        },
    },
)
```